An API key is sensitive data, and form-mode elicitation in the Model Context Protocol (MCP) is meant for non-sensitive information. The 2026-07-28 specification shows a server asking for a key by pointing the user at a URL instead, with these `elicitation/create` parameters:

```json
{"mode": "url", "url": "https://mcp.example.com/ui/set_api_key", "message": "Please provide your API key to continue."}
```

Elicitation is a server's request for additional information from the user via the client. Parameters with this shape, carrying `mode`, `url` and `message`, belong to the type `ElicitRequestURLParams`.